Having built a simple search-then-answer prototype, solo developer Rafael sees precision below one half and wonders whether something is broken. He would like a published baseline for context.

The Claude Cookbook's retrieval augmented generation (RAG) guide, published July 2, 2024, recorded one. Over 100 evaluation questions about the Claude documentation, its Basic RAG retriever scored average precision 0.4283, average recall 0.6592 and average MRR 0.7367. Precision is the share of retrieved chunks that were correct, and recall is the share of correct chunks that were retrieved. MRR, mean reciprocal rank, averages one divided by the position of the first correct chunk.

Rafael should treat these figures as a reference point, not a target to reproduce. The guide's recorded numbers came from a run in which Claude 3 Haiku generated answers and Claude 3.5 Sonnet judged them, so a re-run on current models may give different absolute values.